After cloning a colleague's repository, a front-end developer sees something reformat his files each time Claude Code edits them. He has been opening configuration files one by one to find what is responsible.

A quicker route is the `/hooks` menu. Hooks are handlers that Claude Code runs automatically at specific points in a session, and typing `/hooks` in a terminal session opens a browser of the configured ones. Selecting a hook reveals the full text of what it runs and where it is defined, for example the path of its settings file or the name of its plugin.

To see every hook event, including those with nothing configured, he selects `All events` at the end of the list. The browser is read-only, so it can't change anything. If the formatter is defined in a settings file, he removes it by deleting its entry there.